# Escape on the Claude artifact panel versus on a header button

Escape does different things depending on where focus (the target of your next key press) sits in the Claude artifact panel, the panel that shows an artifact beside a conversation. With focus on the panel itself, Escape closes the panel and sends focus back to where you opened the artifact, or to the message box. With focus on one of the buttons in the panel's header, Escape acts on that button instead, so the panel isn't closed.